# Troubleshooting: a request to update a plugin marketplace fails

**Symptom.** A call to `POST /v1/organizations/plugin_marketplaces/{marketplace_id}`, the Update Plugin Marketplace endpoint of the Claude Plugins API, does not succeed. This endpoint sets the default installation setting of a marketplace that the organization owns.

**If the status is 403, check who owns the marketplace.** Personal marketplaces that belong to individual members cannot be updated through this endpoint, and trying to do so produces a 403. Use the ID of an organization-owned marketplace.

**For a 403, also read the error body.** The endpoint has one error code of its own, `sandbox_egress_restricted`, which also comes with status 403. It appears in the response body at `error.details.error_code`. Inspecting that field tells you more than the status alone. The general HTTP errors that any API method can return are possible here too.

**Confirm the key.** The accepted credential is an Admin API key, and it has to include the `write:plugins` scope.

**Look at the headers.** Sending `anthropic-beta: ce-plugins-2026-09-01` is allowed but optional. Once that beta header is left off, `anthropic-version` becomes mandatory, so a request carrying neither header is incomplete. Adding `anthropic-version: 2026-10-21` satisfies the requirement.

**Verify the organization type.** The Plugins API serves Claude Enterprise organizations and no others. An organization on Claude Platform (Claude Console) cannot call it, and an organization with HIPAA readiness enabled cannot either. In those two cases, changing the headers or the marketplace ID will not help, because the API itself is unavailable to the organization.